A podcast producer wants her co-host to be able to message the bot connected to her Claude Code session. She doesn't know the co-host's numeric Telegram user ID.

Pairing handles this case in the Telegram plugin from Anthropic's claude-plugins-official repository. While the DM policy is `pairing`, which is the default, the flow has three steps. The co-host sends the bot a direct message on Telegram. The bot replies with a code. The producer then approves that person in Claude Code:

```
/telegram:access pair <code>
```

Running `/telegram:configure` with no arguments also lists pending pairings with their codes. The plugin's configure skill describes pairing as a temporary way to capture unknown user IDs, so once everyone is in, the producer should switch it off with `/telegram:access policy allowlist`.